Two partners run an online tea shop. One wrote in the monthly recap that sales rose thanks to their most popular items, and the other asked which items she meant. The P&L (profit-and-loss) narrative example in the month-end-prep skill of Anthropic's Small Business plugin holds that a good narrative names a specific product that drove sales instead of referring generically to "top sellers."

Its sample covers Cascade Candle Co. in March 2024. After crediting revenue of USD 18,400 almost entirely to the Spring Collection launch on March 8, it says: "The Lavender + Sage three-pack was your top seller, accounting for roughly a third of units." The sentence gives both the product's name and its rough share of units. To match it, the tea shop's recap would state which blend sold most and about how much of the month's volume it made up.